**Audience mapping on the Keycloak client for Managed Agents grants: what value?**

*Custom audience mapping. Where is it, and does it point at the MCP server?*

It points at the realm. On the Keycloak client for your self-hosted Claude Managed Agents deployment, open the **Advanced** tab and add a **Custom audience mapping** from the deployment's identity provider to the realm's issuer URL, for example:

```
https://keycloak.example.com/realms/tickets
```

The MCP server's URL goes somewhere else, in the **Audience** mapper of each client scope. You can confirm that Keycloak applies the mapping to the workload authorization grants that the deployment signs: change the **Custom audience mapping** value, have a test agent call a tool in a new session, and look for an `answer` of `invalid_grant` in the session's deployment log. Undo the change afterward.